An engineering manager is about to roll out Claude Code to twelve developers on a Team plan. One of them asks at standup whether their prompts and repository code become training material, and the manager wants a precise reply.

A Team plan falls under Anthropic's commercial terms. For commercial users, meaning Team and Enterprise plans, the API, third-party platforms, and Claude Gov, Anthropic does not train generative models on code or prompts sent to Claude Code. There is one exception: a customer can choose to provide its data to Anthropic for model improvement, for example by joining the Development Partner Program, an explicit opt-in. Unless the organization has made such a choice, the manager can tell the team that their Claude Code prompts and code are not used for training.